**Telling CRM data from channel talk in a status answer**

A reader looking at a deal summary may need to know whether a detail is in the CRM or was only mentioned by a colleague in the channel. Answers that mix both inputs are easier to use when the origin is marked. Claude Tag does this marking: with a CRM connected to the channel, its replies about an account or deal identify what was drawn from the record and what was drawn from the team's conversation.